# Onboarding letter: what our Claude API recipe assistant pays for on every call

Welcome to the team. Our cooking assistant runs on the Claude API, and four parts of each exchange explain most of its bill.

**The fixed prefix.** Our system prompt and tool definitions never change, yet without prompt caching we would pay for them in full with every request. We began with automatic caching, which is the right first move. A breakpoint is the position that marks the end of the cached content, and nothing dynamic may sit above it. The cook's pantry list therefore travels in the user turn and stays out of the system prompt.

**The breakpoint and the clock.** Many independent conversations share our prefix, which is one of two reasons to place an explicit breakpoint on the static part. The other is prefix layers that change at different rates. Cooks often step away for more than five minutes, so we use the 1-hour TTL (time to live). A keep-alive is the alternative. A cook who returns hours later is beyond the reach of the 1-hour TTL.

**Material loaded on demand.** The ingredient-substitution handbook lives behind a tool because a typical question needs one entry. We would reverse that if calls came to need most of the handbook, or if the eval showed misses on cases that hinge on a rule the model has to go looking for. Our tool schemas are small, and below roughly 10K schema tokens, tool search with `defer_loading` is just an extra step. It suits many or heavy schemas.

**The reply.** Long visible answers are controlled mainly by specifying the output shape, so the prompt includes a sample recipe card. We treat `max_tokens` as a backstop, and a stop-sequence sentinel, a marker that ends the response, handles early exits.